A database administrator at a regional utility company gets a request: set up storage for the sessions in which customers share their browser with support staff. He needs to know which columns the table should have.

The feature is Zoom Cobrowse, and the Zoom plugin in Anthropic's knowledge-work-plugins repository describes the usual contents in its "Two Roles Pattern" guide. The first object most real implementations create is a server-side customer session record holding four things:

- a `session_id`
- a generated PIN
- a status, either `active` or `revoked`
- an expiry timestamp

One caution applies to the PIN column. The guide warns against relying on placeholder or provisional PINs from pre-start backend records in user-facing flows. The PIN given to agents should be the value emitted by the customer SDK event `session.on("pincode_updated", ...)`.